The `encoder.py:302` inventory row from the toml 0.10.2 migration run of anthropics/code-migration-kit-with-claude-code had a faulty citation: it pointed to a rulebook row that did not exist. The skeptic round 1 audit caught this, yet found the row's substantive claim, that the rulebook was silent on the matter, to be true. The correction therefore concerned the row's evidence and left its claim standing.